**Where each threat-model detail is recorded**

How sensitive something is goes in `sensitivity`, next to `asset` and `description`, in the Assets table. Which boundary an input crosses and what it can touch go in `trust_boundary` and `reachable_assets`, following `entry_point` and `description`, in the Entry points & trust boundaries table. How bad and how probable a threat is go in `impact` and `likelihood`, after `id`, `threat`, `surface` and `asset`, in the Threats table. These column sets belong to the schema that the Claude Cookbook vulnerability detection agent, a Python Claude Agent SDK recipe from April 22, 2026, gives to its threat-modeling agent.